**My connector is in Claude's directory and accepts identity assertions now. Doesn't it get the Auto-connect label automatically?**

Being listed isn't enough. Anthropic marks only Verified listings as supporting Enterprise Managed Auth, the Team and Enterprise plan feature that Claude calls auto-connect, and you declare support in the developer portal. Before declaring, confirm three things:

- Every pre-launch test case passes for each kind of assertion your server accepts, whether identity provider-issued, Claude-issued, or both.
- Your product's admin settings let a customer's administrator set trusted issuers.
- Your listing and your setup documentation are both published.

If your listing isn't Verified, it won't be marked as supporting Enterprise Managed Auth, however well the implementation works.